**Connecting an unlisted MCP server to Claude Tag**

An MCP server missing from the list that opens with **Add** on Claude Tag's **Claude's connectors** tab can still be connected. Pick **Custom connector**, choose **MCP Connector** as the **Credential type**, and look for the server in the picker. A server that is absent there too gets registered by its URL, and it then appears on the organization's **Connectors** page as well. That registration happens by selecting **Add custom connector…**, typing the URL and clicking **Verify connector**. A **Register anyway** button is a cue to confirm that the URL is right before going ahead.